**I'm new here and people keep mentioning "Claude Tag." What is it?**

Claude Tag is an Anthropic product that lets a team add Claude to a Slack channel, where Claude works alongside the team. It carried a beta label as of September 24, 2026. Members make requests by addressing @Claude in the channel, and whatever Claude posts is visible to everyone there. To reach outside tools, Claude uses connectors: shared ones that an admin attaches to the channel and, with a rollout that Anthropic announced on that date, personal ones that belong to the member making the request.